List Slack Workspaces, in the beta Claude Tag API for Claude Enterprise organizations only, supplies the `slws_` ID of a workspace. That ID is what you need to attach a Bundle, a named set of access for Claude, to the workspace. Send it as `slack_workspace_id` in a target like this one:

```json
{
  "type": "slack_workspace",
  "slack_workspace_id": "slws_011CZkZnWa7xPc3uJfZe5LgT"
}
```

The attached Bundle also reaches the workspace's channels, public ones included.